A scheduled task's run can begin from a request to run it now, a call to the task's endpoint, a GitHub event or its own schedule. The Compliance API records these on a remote session as `on_demand`, `api`, `github_event` and `scheduled`, a set that may grow. Listing sessions with `GET /v1/compliance/apps/sessions/remote` never reveals the cause, since the value is always null there. It is filled in only for sessions returned as the user's chat, and stays null if unknown. The field is `scheduled_task_trigger`.